**Subagents versus agent team teammates in Claude Code**

Subagents in Claude Code each have their own context window, return a result to the caller, and have all their work managed by the main agent. Subagents that Claude named when it spawned them can also message each other. Teammates in an agent team, an experimental feature, also have their own context windows but are fully independent. They message each other directly and coordinate themselves through those messages, plus a shared task list for agents that have the Task tools.